An event router in a warehouse safety-training bot splits every event type on the dot and files it by `id`. It ran cleanly on Claude Managed Agents until live reply text was switched on, and now two new event types crash it.

Those two are `event_start` and `event_delta`, the preview events of event deltas (beta, header `managed-agents-2026-04-01`). Persisted events follow a `{domain}.{action}` naming convention, as in `agent.message`, and these two type strings are the exception. They also have no `id` or `processed_at` of their own. The only identifier they carry is the `id` of the event they preview.

Handle them first, before the generic path. In Python, with events parsed as dictionaries:

```python
if event["type"] == "event_start":
    target = event["event"]["id"]
elif event["type"] == "event_delta":
    target = event["event_id"]
else:
    domain, action = event["type"].split(".", 1)
```